**Troubleshooting: three frustrations with AI in research work**

Claude Academy's beta course AI Fluency for Scientists has life scientists build three things: a workspace, a weekly agent and a five-task benchmark. Each one answers a different complaint.

**Symptom: the answers are generic, and you keep re-explaining your project.**
*Cause:* the course notes that AIs tend toward generic answers when they lack context about your work.
*Remedy:* "Give AI the context and goals it needs" covers what an AI has to know to be helpful and how to carry that context from one session to the next. The workspace that you build in the course is one where Claude already knows your research.

**Symptom: the AI helps only while you sit with it.**
*Cause:* in a chat, every step is directed by you, so the time savings last only as long as you are there.
*Remedy:* "Learn to work agentically" teaches how to hand over a whole workflow and how to judge whether to trust what comes back. You finish it with a tested skill that does part of your work as you would, plus an agent that finds new papers in your field and reports weekly.

**Symptom: a new model is out, and you can't tell whether it matters to you.**
*Cause:* public scores reveal little about performance on your own tasks.
*Remedy:* "Set benchmarks for the progress that matters to you" has you build your own benchmark. With its five tasks, you can see within minutes whether the new model does your work better.